**Design note: a skills report for Google Cloud and Microsoft Foundry**

**Goal.** One report shows the skills visible through two deployments of Claude, using List Skills (`GET /v1/skills`, in the beta part of the Claude API reference).

**Fetching on Google Cloud (Anthropic managed).** The URL embeds the project and the workspace ID ahead of `/invoke/v1/skills`. The bearer token comes from the gcloud command `gcloud auth application-default print-access-token`.

```bash
curl https://claude.googleapis.com/v1/projects/$ANTHROPIC_GOOGLE_CLOUD_PROJECT/locations/global/workspaces/$ANTHROPIC_GOOGLE_CLOUD_WORKSPACE_ID/invoke/v1/skills \
    -H 'anthropic-version: 2026-10-21' \
    -H "Authorization: Bearer $(gcloud auth application-default print-access-token)"
```

**Fetching on Microsoft Foundry.** Here the credential is a key in the `api-key` header, and the hostname begins with the Foundry resource name.

```bash
curl https://$ANTHROPIC_FOUNDRY_RESOURCE.services.ai.azure.com/anthropic/v1/skills \
    -H 'anthropic-version: 2026-10-21' \
    -H "api-key: $ANTHROPIC_FOUNDRY_API_KEY"
```

**Report columns.** The columns follow the fields of a skill in the endpoint's example 200 response, where each skill is an entry in the `data` array. The row key is `id`, a value such as `skill_01JAbcdefghijklmnopqrstuvw`. The label column uses `display_name`, the version column uses `latest_version_id`, and two date columns use `created_at` and `updated_at`. The origin column reads `source.type`, because `source` is an object such as `{"type": "custom"}`. The remaining field, `type`, is `"skill"` in that example and is left out of the report.

**Failure handling.** Each fetch records the HTTP status. It also records `error.details.error_code` from the body when that field is present, because List Skills can answer with `claude_code_key_creator_not_member` or `organization_on_hold`, and both use status 400. The general HTTP errors that any method can return are reported under their own status.